**`project_file` and the Compliance API download endpoint**

`project_file` entries are returned by a project's attachments endpoint in the Claude Compliance API. Their content is downloaded with the endpoint used for files referenced in chat messages, "Download file content":

```
GET /v1/compliance/apps/chats/files/{claude_file_id}/content
```

The id of the `project_file` goes into the path as `claude_file_id`. Although the route contains `chats/files`, it is the correct endpoint for the id of any `project_file` that the attachments endpoint returns.